When a question calls for evidence from current literature rather than general AI knowledge, Claude can answer from a search of Wiley journals and research databases. The connector that performs this search is Scholar Gateway, which is in Beta. Users should not expect results from other publishers yet, since Wiley is the sole content provider during the Beta and further publisher sources are announced for a later time.